The Ruby SDK from Anthropic is the one exception to a shared SDK capability: replacing the HTTP client, the component that sends requests to Claude, when the SDK client is created. Python does that with `http_client`, TypeScript with `fetch`, and Java with `ClientOptions.builder().httpClient()`. Ruby offers no such replacement. Its constructor, `Anthropic::Client.new`, accepts a `proxy` option instead. Middleware, which intercepts requests and responses, is a separate hook that Ruby does support, registered at client creation with `middleware: [first, second]`.